**I'm a skeptical MD. Does Rogo claim anything beyond making analysts faster?**

It does. Strib Walker, Head of Product at the finance AI platform Rogo, told Anthropic: "This is really about enabling workflows that didn't exist before, not just speeding things up." He said users can create and iterate on full outputs, such as decks and financial models, much earlier in the process, and can explore multiple directions in parallel without the usual time constraints. In his view that changes how work gets scoped and executed. On skepticism, he said users often move to excitement once they see something usable emerge, and the shift tends to stick once they validate the results.